Oluwaseun has opened a public endpoint to receive agent notifications and realizes that anyone who finds the URL could post fake ones. The Claude Cookbook's reference webhook handler for Claude Managed Agents, published April 8, 2026, checks a signature first. Written in Python with FastAPI, it computes an HMAC-SHA256 hex digest of the raw body using the `whsec_...` signing secret from the Console, compares it with the `x-anthropic-signature` header, and returns 401 on a mismatch.

```python
import hmac
import hashlib
import json
from fastapi import FastAPI, Header, HTTPException, Request

app = FastAPI()
WEBHOOK_SECRET = "whsec_..."  # load from your secrets manager

def verify(body: bytes, sig: str) -> bool:
    expected = hmac.new(WEBHOOK_SECRET.encode(), body, hashlib.sha256).hexdigest()
    return hmac.compare_digest(expected, sig)

@app.post("/webhooks/anthropic")
async def receive(req: Request, x_anthropic_signature: str = Header()):
    body = await req.body()
    if not verify(body, x_anthropic_signature):
        raise HTTPException(401)
    event = json.loads(body)
    session_id = event["resource_id"]
    # branch on event["event_type"] here
    return {"ok": True}
```

After verification, the session id comes from `event["resource_id"]`, and `event["event_type"]` selects the branch, such as `session.status_idled` or `session.budget_reached`. FastAPI has to be installed separately.